**Letting Claude reach only chosen domains**

To let Claude reach a set of domains in Claude Desktop on third-party (3P), name them in a list such as `["docs.example.com", "*.example.corp"]`. The bare domain `example.com` isn't matched by `*.example.com`, which needs at least one leading label, as in `a.example.com` or `a.b.example.com`. Before listing a host shared by many organizations, such as a cloud provider's API endpoint, note that shell commands can use any account's credentials there and move data to an outside account. The list is the value of the `allowedEgressHosts` key.